# Annotated TypeScript: pruning blocks before the last handover

When a model such as `claude-fable-5` refuses midway through a stream, server-side fallback lets another model continue and inserts a `fallback` block at the switch. The feature is in beta on the Claude API and on Claude Models on Google Cloud (Anthropic managed). This function prepares the mixed assistant turn for the next request:

```typescript
type Block = { type: string };

const DROP = new Set([
  "tool_use",
  "thinking",
  "redacted_thinking",
  "connector_text",
]);

function prune(content: Block[], hasResult: (b: Block) => boolean): Block[] {
  const last = content.map((b) => b.type).lastIndexOf("fallback");
  return content.filter((b, i) => {
    if (i >= last) return true;
    if (b.type === "server_tool_use") return hasResult(b);
    return !DROP.has(b.type);
  });
}
```

**`lastIndexOf`.** A turn can hold several handovers, and the boundary is the final one. With no `fallback` block, or a single one at index 0, nothing is removed.

**`tool_use` in `DROP`.** A client tool call made before the boundary is discarded. The caller also has to avoid sending a `tool_result` for it.

**`hasResult`.** This is the application's own check. A `server_tool_use` block before the boundary survives together with its result and is removed when no result exists.

**The other three types.** Both forms of thinking are removed before the boundary, and so is `connector_text`, which holds the text that appears between tool calls in some responses.

**The request that follows.** The output still contains `fallback` blocks in their original order, so the next call needs a `server-side-fallback` beta such as `server-side-fallback-2026-07-01`. That holds whether or not the call sets `fallbacks`.

Requests that enable Resumable Messages follow different rules for which blocks stay in `content`.